**What settings produced Anthropic's Global-MMLU scores for Claude? Were any questions dropped?**

Global-MMLU is the 42-language extension of the MMLU test set that Anthropic uses to report multilingual performance for Claude Fable 5.2, Claude Opus 5.6, Claude Sonnet 5.6 and Claude Haiku 5.5. Every reported score is zero-shot and uses adaptive thinking with the effort level set to `max`.

Some questions were dropped. The scores leave out two kinds: questions that safety classifiers blocked, and questions that went unanswered. The exclusion is small, at most 1.7 percent of the questions for any single score. If your application runs with a different thinking or effort configuration, keep in mind that the published numbers describe the `max` setting.